A retired electrician has a Windows laptop with no developer tools on it and a new pocket computer on the end of a USB-C cable. He asks how the project files can reach his machine. The cwc-makers plugin in the anthropics/claude-plugins-official repository answers through its `/maker-setup` command, which onboards a Cardputer-Adv. On Windows without `git`, the command has Claude fetch the moremas/build-with-claude repo in PowerShell:

```
curl.exe -L -o bwc.zip https://github.com/moremas/build-with-claude/archive/refs/heads/main.zip; tar -xf bwc.zip; Rename-Item build-with-claude-main build-with-claude
```

The line has three parts. `curl.exe` saves the `main.zip` archive as `bwc.zip`, `tar -xf` extracts it, and `Rename-Item` changes the folder name from `build-with-claude-main` to `build-with-claude`. Claude is told not to install `git`, because the command says that `curl` and `tar` ship out of the box with Windows 10+.